**Q: Our admin turned on auto-delete for old chats in Claude Desktop. I pinned the ones I care about, so those are safe, yes?**

Pinned sessions aren't exempt. When an administrator sets a retention period in Claude Desktop on third-party (3P), for example with `chatSessionRetentionDays`, the app deletes sessions that stay idle past it, pinned or not. Idle time counts from the session's last activity, such as a message, or from when the app imported the session, whichever is later.

In Claude Desktop 20.10192.0 or later, opening a chat or a task also counts as activity. Before version 20.10192.0, opening one counts as activity only until the app quits, so on those versions looking at an old chat doesn't protect it beyond that run of the app.